Thursday is an onsite day, and an interview coordinator needs several things in view: who is coming, which interviews lie ahead, what feedback is already in, and what remains to be done. His company runs hiring in Ashby, an applicant tracking system, and he asks whether Claude can pull this sort of information.

The Ashby plugin for Claude includes seven retrieval tools for candidates, interviews and pipelines, as named in its Claude marketplace listing:

- `get_candidate`
- `get_interview_plan`
- `get_interview_details`
- `get_job_pipeline`
- `get_pending_tasks`
- `get_submitted_feedback`
- `get_upcoming_interviews`

Judged by their names, `get_upcoming_interviews`, `get_submitted_feedback` and `get_pending_tasks` line up with his questions about the schedule, feedback and open work. He connects Ashby through "Add to Claude" on the listing and asks in the conversation. The listing says every request respects his existing permissions.